# Configuration review: file size settings in Inference hooks

This review covers a Claude Enterprise organization's draft settings for Inference hooks file checks (beta). With **Check files** on, Anthropic sends a file frame, a verdict request about a covered file, to the organization's AI security server.

| Setting | Draft value |
| --- | --- |
| **Send file content** | On |
| **Largest file size (MB)** | 50 |
| **File verdict timeout (ms)** | 10,000 |
| **Files over the limit** | **Allow with no check** |

**Largest file size.** The value 50 is out of range. The field takes whole numbers from 1 to 30, defaults to 30, and counts 1 MB as 1,048,576 bytes.

**Send file content.** This switch is off by default and available only while **Check files** is on. Where the upload route can send it, the frame carries the whole file, possibly with parts the app doesn't display. Confirm that the server needs the bytes and accepts request bodies up to 64 MiB. If it accepts less, reduce the size limit until frames fit.

**File verdict timeout.** The draft matches both the default and the top of the 1 to 10,000ms range. Sending the frame counts against this budget, and a slower verdict is handled as an unreachable server.

**Files over the limit.** **Allow with no check** passes an oversized file without any frame, so a member could avoid inspection by making a file larger than the limit. **Block**, the default, refuses such files except in shadow mode (where denies block nothing) or outside the rollout percentage. This choice saves right away.

**Order of work.** The timeout and size can be entered while **Check files** is still off, then stored with **Save changes** or Enter. If **Check files** is later switched off, the size limit stops applying and **Send file content** turns off and stays off until enabled again.